**Q: When weighing Claude subscriptions against pay-as-you-go for Claude Code, comparing dollar totals is all the ROI guide does, isn't it?**

No, it also checks capacity. The Claude Code ROI guide in Anthropic's claude-code-monitoring-guide repository uses `claude_code.token.usage`, the token consumption metric, to compute average tokens per user per month. That figure helps determine capacity needs and whether users would hit subscription limits, and the pseudocode counts the users who would exceed the Claude Pro tier limit:

```
avgTokensPerUserPerMonth = sum(claude_code.token.usage) by (user.account_uuid) / activeUsers
usersExceedingProTier = count(users where avgTokensPerUserPerMonth > proTierLimit)
```

In the guide, `activeUsers` is the number of distinct `user.account_uuid` values with `claude_code.session.count > 0`. The example names `proTierLimit` without assigning it a value.